**Token prices shared by Claude Opus 5 and Claude Opus 4.8**

Claude Opus 5 costs $5 USD per million input tokens and $25 USD per million output tokens, and Claude Opus 4.8 has identical prices. Prompt cache reads on these two models are $0.50 USD per million tokens. The cache read price varies by model: Claude Fable 5.2 charges $0.20 USD per million tokens for it, with input at $8 USD and output at $40 USD per million tokens.